Two of your end customers' Claude API user profiles might have the same email address or name, and Anthropic can see that overlap from hashes you supply. If you lowercase an address before hashing it for one profile and skip that step for another, the computation differs and the match can be lost. Pick a hash function, use it across all profiles, and keep your handling of whitespace and case uniform. The results go in `external_user_details.email_hash` and `external_user_details.name_hash`.